Before a small veterinary practice adds a literature search tool to Claude, its part-time IT helper wants to write down what comes in the package and which address it reaches out to. He keeps a simple inventory of every tool the practice uses.

For the PubMed plugin in the Claude marketplace, the inventory entry is short. Under "What's included", the listing shows "Connectors (1)": a single connector, named PubMed. That connector connects to this address:

```
pubmed.mcp.claude.com
```

The plugin itself is described as a "PubMed MCP server for searching biomedical literature and research articles." His entry therefore records one connector, called PubMed, and one host, pubmed.mcp.claude.com. The listing also offers a "Connect PubMed" link for that connector, which opens in a new tab.